In a freight broker's carrier-matching agent, the loop around Claude's tool runner builds the message history itself, copying over only the kinds of content it recognises and discarding the rest. That filter becomes a hazard after upgrading to the `anthropic` Python SDK 1.x, where compaction, the condensing of a long conversation, is done on the server as a beta feature instead of through the removed `compaction_control` argument:

```python
runner = client.beta.messages.tool_runner(
    ...,
    betas=["compact-2026-01-12"],
    context_management={"edits": [{"type": "compact_20260112", "trigger": {"type": "input_tokens", "value": 100_000}}]},
)
```

With this setting, a reply's `message.content` can include compaction blocks, and a filter written before the switch would drop them. A loop that rebuilds `messages` itself must append the full `message.content`, with those blocks included. For the broker, the fix is to remove the filter and append the content whole.